**An extra middleware retry after a 429 or 529**

Seeing the same fallback request go out twice, the second time lacking `speed`, points to a specific configuration in the Claude SDK's client-side refusal fallback middleware. The original request used fast mode, the entry omitted `speed`, and the resulting `"fast"` retry hit a 429 or 529 error. Only those errors trigger the single resend: on a model with no fast mode, the same omission yields a 400 error. Writing `"fast"` on the entry keeps it fast only, and `null` retries at standard speed from the start.